# Briefing: model and tool controls for Claude Code administrators, versions 2.1.166 to 2.1.175

Claude Code, Anthropic's agentic coding tool, gained four policy changes across these releases that matter to people who configure it for a team.

**Model allowlist (2.1.175).** `availableModels` is the list of models a user is allowed to run. The managed setting `enforceAvailableModels`, added in 2.1.175, extends that list in two ways when it is enabled. The allowlist also governs the Default model, so a Default that would resolve to a disallowed model falls back to the first allowed model. User and project settings also lose the ability to widen a managed `availableModels` list.

**Invalid entries in remote policy (2.1.169).** One bad entry in remote-managed settings used to cause the whole payload to be dropped silently. Since 2.1.169, the remaining valid policies are applied and the validation error is surfaced. The same release made the threshold for the "CLAUDE.md is too long" warning scale with the model's context window.

**Bundled features (2.1.169).** The `disableBundledSkills` setting hides bundled skills, workflows and built-in slash commands from the model. The environment variable `CLAUDE_CODE_DISABLE_BUNDLED_SKILLS` was added alongside it for the same purpose.

**Deny rules (2.1.166).** A deny rule names a tool that Claude Code may not use, and since 2.1.166 its tool-name position accepts glob patterns. The pattern `"*"` denies all tools. Allow rules are stricter, because they reject globs that are not for MCP tools. If a deny rule names a tool that Claude Code does not know, a warning appears at startup.